**The Production Checklist in the Zoom plugin's Video SDK Windows guide**

The Production Checklist in the Zoom plugin's Video SDK Windows guide is meant for use before deploying. It has eight items, covering audio, video, memory, threading, disposal, frame rate, error handling and cleanup.

```
[ ] Audio: Set audioOption.connect = false, start in onSessionJoin
[ ] Video: Subscribe only after onUserJoin/onUserVideoStatusChanged
[ ] Memory: Track and cleanup all native handlers
[ ] Threading: Marshal all UI updates to main thread
[ ] Disposal: Implement IDisposable with destructor/finalizer
[ ] Frame Rate: Throttle video at 30fps to prevent UI lock
[ ] Error Handling: Try/catch all SDK calls
[ ] Cleanup: LeaveSession before Cleanup on app close
```